**Is there a way to hook Claude up to PayPal?**

Yes. The Claude marketplace lists a PayPal connector under the tagline "Access PayPal payments platform," and its page has an "Add to Claude" button for adding it. The connector is a PayPal MCP server, which the listing says enables AI agents to interact with the PayPal platform. It exposes PayPal operations as named tools that an assistant can call. Among the listed tools are `create_invoice`, `get_order` and `list_transaction`, so the connection reaches into day-to-day payment work such as invoicing, orders and transaction history.